The row for connecting a different credential in Claude Tag, Claude's Slack agent, normally lets an admin give one workspace or channel its own credential for a service Claude already uses. It appears under **Connect new** on that place's page. The row is unavailable wherever the credential can't be changed at that place, for instance when a channel rule is what brings the service there, and it states the reason it is unavailable.